A mobile developer starts a Claude Code session that should run on her company's own hardware, and she can't pick the team's github.com repository. A teammate says the runner process on the host is healthy.

Picking github.com repositories for sessions in a Claude Code self-hosted environment depends on two things on the claude.ai side. A self-hosted environment runs cloud sessions on infrastructure the organization operates and is in public beta on Team and Enterprise plans.

First, an Owner must turn on the GitHub connector, found at https://claude.ai/admin-settings/connectors. Second, each developer needs a GitHub connection of their own. The Owner's switch doesn't replace the personal connection, so she should ask an Owner whether the connector is on and then check that she has connected GitHub herself.